**Q: I've connected several apps to Claude. Will it pull details from them while we work on a whiteboard?**

Not at launch. Claude Whiteboards is in beta, and one of its launch limitations concerns connected apps: Claude works from what's on the board and doesn't use context from the apps you've connected.

If a detail that lives in one of those apps matters to your plan, bring it to the board yourself. You can talk, type, or sketch your ideas, and a board also accepts pictures and videos. Don't expect Claude to fill in the board with information from a connected app.